A bicycle-repair advice app on the Claude API gets a new prompt line holding answers to three sentences. Spend drops at once, and the developer is ready to log it as a pure improvement.

This kind of line is a brevity cap, and it saves money through shorter replies. That makes it a tradeoff against reply quality. A rider asking how to adjust a derailleur now receives less text, and whoever owns the product should decide whether that is acceptable.

The report on the change should carry two numbers side by side: the cost saving and the change in median reply length. The developer can compute the median from eval transcripts before and after the cap, with no other change in that round. Presenting both figures lets the owner weigh the lower bill against what riders no longer get in each answer.